**Questions and answers: putting MCP's deprecation policy in context**

These questions concern SEP-2596, the Model Context Protocol (MCP) policy for retiring individual specification features. It was created 2026-04-17 and is a Final Process SEP, kept as a record of the accepted design.

**Is it unusual for a protocol to have deprecation rules apart from its version numbers?**
No, and SEP-2596 points to three precedents. Kubernetes has a deprecation policy, Node.js has a deprecation cycle, and the IETF has published documents such as RFC 8996, which deprecates TLS 1.0 and 1.1 within the TLS family. All of them maintain feature-level rules alongside release versioning.

**Does SEP-2596 overlap with SEP-1400?**
The two answer different questions. SEP-1400 proposes that MCP swap its date-based revision identifiers for semantic versioning, so its subject is how revisions are numbered. SEP-2596 is about retiring features within a revision.

**Would a move to semantic versioning force a rewrite of the deprecation policy?**
It would not. The removal window is measured from a revision's release, and the identifier attached to that revision plays no part. Dated or semantically versioned, revisions are handled identically.

**Why did MCP not promise a multi-year window?**
At the NYC maintainer meeting of March 31, 2026, maintainers floated "one year supported plus one year deprecation" and recorded reluctance to go longer, because the agentic space moves quickly. That discussion also noted that even this model might burden SDK maintainers. SEP-2596 settled on a twelve-month minimum for the Deprecated state.

**Why was a policy wanted at all?**
Earlier retirements were handled ad hoc. JSON-RPC batching, for example, was added in revision `2025-03-26` and removed in `2025-06-18` with no deprecation period.